While reviewing logs, a game studio's tools programmer finds that a patch went to players without anyone clicking Approve. The release agent's build script had run on a machine where `ANTHROPIC_API_KEY` was set.

The studio's client follows the TypeScript reference custom tool loop for Claude Managed Agents (beta sessions API, `@anthropic-ai/sdk` 1.19.0 or later). That loop treats the first processed `user.tool_confirmation` for a call as the decision, whoever sent it:

```typescript
{ type: "user.tool_confirmation", tool_use_id: call.id, result: "allow" }
```

This design lets another client, or an earlier run of the same process, approve a call. It also means that a script able to use an API key, a Claude API access token or a self-hosted worker's cloud credentials can approve its own call. All three kinds of credential must stay out of the script's reach. If that is impossible, the client records the user's answer before sending it and runs the call only when that record allows it.